### Grouping tool calls by the script that made them

*For tracing, I want to attach every tool call to the code run behind it and to that run's final output. Do I need to invent my own correlation key?*

The Claude API already supplies one. With programmatic tool calling (code execution tool `code_execution_20260120` or later), the code execution call has an ID starting with `srvtoolu_`. Every `tool_use` block triggered by that code repeats it as `caller.tool_id`:

```json
"caller": { "type": "code_execution_20260120", "tool_id": "srvtoolu_xyz789" }
```

The closing `code_execution_tool_result` block holds the same value in `tool_use_id`:

```json
"tool_use_id": "srvtoolu_xyz789"
```

Group your trace on that string. Keep it distinct from each tool call's own `toolu_` ID, which is the one your `tool_result` blocks reference.